**Q: I wrote "always answer in formal language" in my Claude project's description, but it doesn't seem to have any effect. Isn't that where the rules go?**

The description is the wrong field for that. Claude does not directly see a project's description. That text is there for people: it helps you and your teammates understand what the project is for.

Claude's behavior is set through project instructions, which tell it how to act across all conversations in the project. Click "Add" or "+" next to "Instructions," enter your rule about formal language, and click "Save instructions." The rule then applies to every chat in that project. Keep the description for a short summary of what you're working on.